Ingrid writes parsing rules for her university's trace pipeline. She handled two approval values for Claude's tool calls in Outlook and Excel, and a third one keeps landing in her error bucket.

The value is `deferred`. It appears in Claude for M365 traces on a custom OpenTelemetry collector, available to Claude Enterprise organizations and direct-provider deployments on Amazon Bedrock, Google Cloud Vertex AI, Microsoft Foundry, or an LLM gateway. On an `agent.tool_execution` span, `tool.accept_decision` records whether approval was required at tool start. `deferred` means none was required and the tool is one of six that the add-in does not hold for approval before they start.

The six are `execute_office_js`, which runs a script Claude wrote, `store_blob`, and Outlook's `present_draft_email`, `present_draft_event`, `set_appointment_recurrence`, and `update_writing_style`. Some can still ask during the run. Ingrid accepts `deferred` alongside `manual` and `auto_accept`.